An AWS `provider_config` in a response from the Claude API's beta Update External Key endpoint describes the AWS KMS key behind an organization's CMEK config. In an example response it has four fields: `type` set to `"aws"`, a `kms_arn`, a `region`, and a `role_arn` for an IAM role.

```json
"provider_config": {
  "kms_arn": "arn:aws:kms:us-east-1:111122223333:key/abcd1234-5678-90ab-cdef-000011112222",
  "type": "aws",
  "region": "us-east-1",
  "role_arn": "arn:aws:iam::111122223333:role/anthropic-cmek"
}
```